A logistics firm's agent runs code that depends on a sister company's Claude API key, and the developer can't find a way to move that call out of the sandbox.

Claude Managed Agents (beta) has a list of trusted organizations for this case, available to eligible organizations. Once the sister company is added, its access tokens and API keys work in the firm's sandboxes just as those from the session's organization (the one that runs the session) do.

Trust doesn't cover everything. Two groups of calls still have to leave the `limited` sandbox:

- Calls that fail with a key from any organization.
- Calls that trigger a Claude Code routine in another organization, including a trusted one.

The second group remains because a routine token from a trusted organization still counts as another organization's key.